Staff at a greenhouse-automation firm put two kinds of question to their engineering agent. "Is it risky to let each controller store its own watering schedule?" deserves a second opinion. "What is 18 valves times 4 zones?" does not.

The advisor tool, in beta under the header `advisor-tool-2026-03-01`, lets the executor model ask a stronger advisor. Anthropic's Claude Haiku 4.5 coding block and its Opus checkpoint block both tell the executor to call the advisor first on design, architecture and risk questions that touch no file. When the reply would be analysis or a recommendation with no other tool calls, a second opinion is highest-value.

The arithmetic case is spelled out in the Opus text alone:

```text
(This does not apply to simple factual lookups or arithmetic; those you answer directly.)
```

The Haiku block omits that sentence and targets predominantly coding or write workloads. The Opus block is for executors seen under-calling, never a default.